**`ANTHROPIC_AWS_API_KEY` and the AWS clients**

`ANTHROPIC_AWS_API_KEY` supplies an API key to the AWS clients of the Anthropic SDKs. In the releases for Claude API version `2026-10-21`, this variable and each client's API key option move to `Authorization: Bearer`:

- Python: `api_key` of `AnthropicAWS`
- TypeScript: `apiKey` in `@anthropic-ai/aws-sdk`
- C#: `ApiKey` in `AwsClientOptions`, in the `Anthropic.Aws` release that depends on v13
- Go: `APIKey` in `aws.ClientConfig`
- PHP: `apiKey` of `Anthropic\Aws\Client`
- Ruby: `api_key:` of `Anthropic::AWSClient`

Java differs, because `apiKey` on its `AwsBackend` builder was already a bearer token.